**`BetaToolRunner` in the Anthropic Go SDK**

`BetaToolRunner` is the beta tool runner in the Anthropic Go SDK, provided via the `toolrunner` package. It handles the tool use conversation loop automatically, running the tools that Claude calls until a final response arrives, and it is recommended over a manual loop. With `weatherTool` as a tool built through `toolrunner` and `params` as an `anthropic.BetaMessageNewParams` value, a runner looks like this:

```go
runner := client.Beta.Messages.NewToolRunner(
    []anthropic.BetaTool{weatherTool},
    anthropic.BetaToolRunnerParams{BetaMessageNewParams: params, MaxIterations: 5},
)
```